To save setup time, a developer building a code-review bot runs the agent's shell commands on the same cloud machine, with the same access, as the process that fetches jobs. The bot executes test suites from strangers' pull requests, and a colleague asks what those tests could get hold of.

The concern is well founded. The bot uses Claude Managed Agents (beta) with a self-hosted sandbox through a cloud platform. In that setup the worker, the process that claims work items, authenticates with the platform's credentials rather than the environment service key. Tools run with whatever permissions their process has.

One rule holds on every cloud platform: run tool calls where neither the worker's cloud credentials nor the cloud metadata server is reachable. The developer should move test execution to a location cut off from both, so that pull request code can't get to either one.